**Worked example: too many agents for the daily spend limit**

An administrator selects a large set of agents for risk detection on a self-hosted Claude Managed Agents server. Risk detection reviews agent sessions in checks, flags high-risk sessions, and has a daily spend limit.

**Monday.** The page shows "Risk detection limit reached", and no email arrives. The silence is expected, because a check that reaches the spend limit or fails sends no email. A server at the limit can also show **Couldn't check any sessions**. The limit resets at 12:00 AM UTC, and after that the administrator can click **Run check** or wait for the daily check. To stay under the limit, she selects fewer agents.

**Tuesday.** The page reads **Last checked 6 of 9 sessions** and doesn't identify the missing three. She searches the server log for `call failed`, `no usable reply`, `session not reviewed`, and `session left out`, since those lines name the sessions. A session is left out when it's too large or when the check reached a limit. She watches the count on later days, because a growing gap can mean that the server lost access to the model.

**Wednesday.** The daily check finds a new high-risk session, and an email arrives. That combination, a daily check plus new high-risk sessions, is the only trigger for emails about flagged sessions. An agent was also paused automatically, and she resumes it.

**Thursday.** The agent is paused again. It still meets the rule for pausing agents automatically, so the next check was able to pause it a second time.